**Q: Why does Anthropic single out products for minors? Isn't a user just a user?**

Anthropic treats minors as a distinct case because it recognizes that children have unique vulnerabilities and needs in digital spaces. Its guidelines for organizations serving minors have a stated purpose: to create a safer digital environment and to mitigate risks. For that reason, an organization that lets minors directly interact with a product built on Anthropic's API(s) is expected to add safeguards, which cover technical measures, regulatory compliance, and disclosure that the user is talking to an AI system.